**Worked Example: Two Requests Reach Anthropic's Legal Queue**

Anthropic's legal team, as described in December 2025, designed its Claude workflows so that they route to lawyers for approval, not around them. Two requests show where Claude's part ends.

**Request one: a nonprofit board seat.** An Anthropic employee wants to join a nonprofit board, which requires clearing conflicts of interest.

1. The employee fills out the Outside Business Activity Request Form, giving their department, manager and a description of the proposed activity.
2. Claude analyzes the form against the conflict-of-interest (COI) policy framework and asks for more information if it needs to.
3. A recommendation goes to lawyers via Slack, and approval rests with them.

Previously, lawyers had to interview the employee, with some back-and-forth, to learn the details and possible conflicts.

**Request two: a blog post.** A marketer needs legal review on a tight turnaround.

1. The marketer pastes the draft into the Marketing Material Self-Review Tool in Slack, where Claude flags issues by risk level and suggests fixes.
2. The marketer submits a ticket, which is triaged to the right lawyer with the issues pre-flagged.
3. The lawyer does the final pass. "I still read the blog post. I'm still reviewing the work," said Associate General Counsel Mark Pike.

According to Anthropic, marketing review turnaround dropped to 24 hours after the tool was implemented, from two to three days before.

Both cases follow the guidance Anthropic drew from Pike's experience. Because AI can still hallucinate, citations and outputs should always be verified, and AI should handle first pass, triage and drafting, not final judgment.